Switching a TypeScript Claude API client from a key to a token once required clearing the key by hand with `apiKey: null`. In `@anthropic-ai/sdk` v1, `client.withOptions({ authToken })` is enough, because the new credential displaces the old. The same release limits each constructor or `withOptions()` call to one of `apiKey`, `authToken`, `credentials`, `config` or `profile`, ignoring `null` and `undefined`. Exceeding that limit throws a `TypeError`.

```typescript
// v0: sent the API key and ignored `credentials`
// v1: throws a TypeError
const client = new Anthropic({ apiKey, credentials });
```